**Should I unlock the keychain?**

Yusuf, a build engineer on a Mac, gets `Couldn't read the stored credentials for MCP server "<name>"` from Claude Code, with a request to unlock his keychain. A coworker sent him an unlock command, but he wants to know whether it applies.

He should first run `claude doctor` in the shell session he runs Claude Code from and check its report for a keychain warning.

* If a `macOS Keychain is not writable` warning suggests `security unlock-keychain`, or his shell has no `claude` command, he runs this in that same shell session:

```bash
security unlock-keychain ~/Library/Keychains/login.keychain-db
```

* If the warning says `Unlocking the Keychain won't help`, he skips the command and follows the fix given in the warning.
* If the report lists no keychain warning, he skips the command.

Afterward he tries the request again where the message appeared.